**Which element is a plain straight line between slide items, and how do I keep it perfectly horizontal?**

It is a connector, `<p:cxnSp>`, and `cy="0"` in `<a:ext>` makes it horizontal. The pitch-deck skill's XML reference (Pitch Agent plugin, anthropics/financial-services) gives this pattern:

```xml
<p:cxnSp>
  <p:nvCxnSpPr>
    <p:cNvPr id="15" name="Straight Connector 14"/>
    <p:cNvCxnSpPr>
      <a:cxnSpLocks/>
    </p:cNvCxnSpPr>
    <p:nvPr/>
  </p:nvCxnSpPr>
  <p:spPr>
    <a:xfrm>
      <a:off x="500000" y="2500000"/>
      <a:ext cx="5000000" cy="0"/>
    </a:xfrm>
    <a:prstGeom prst="line">
      <a:avLst/>
    </a:prstGeom>
    <a:ln w="12700">
      <a:solidFill>
        <a:srgbClr val="E67E22"/>
      </a:solidFill>
    </a:ln>
  </p:spPr>
</p:cxnSp>
```

The geometry is `prst="line"`, and `<a:ln w="12700">` holds the solid fill color. `E67E22` is a placeholder for a brand color, and the pattern is meant for reference and targeted edits.